**`client.messages.create` for legal summarization (Python)**

`client.messages.create` is the Messages API call behind the basic, multi-shot and general guided summaries in the Claude Cookbook guide "Summarization with Claude" (August 2024). It names the model `claude-sonnet-5-5`, sets a system prompt that casts Claude as a legal analyst, sends the summarization prompt as a single user message, and stops at `</summary>`. The enclosing functions give `max_tokens` a default of 8192.

```python
response = client.messages.create(
    model="claude-sonnet-5-5",
    max_tokens=max_tokens,
    system="You are a legal analyst known for highly accurate and detailed summaries of legal documents.",
    messages=[{"role": "user", "content": prompt}],
    stop_sequences=["</summary>"],
)
```